A backend developer wants to ship a specialist helper with his Claude Code plugin, one that concentrates on writing tests, and he needs to know what file defines it. The plugin-structure skill from Anthropic's plugin-dev plugin calls such helpers agents, or subagent definitions. They are Markdown files with YAML frontmatter in the `agents/` directory, and all `.md` files there load automatically. The skill shows this format:

```markdown
---
description: Agent role and expertise
capabilities:
  - Specific task 1
  - Specific task 2
---

Detailed agent instructions and knowledge...
```

The `description` states the agent's role and expertise, and `capabilities` lists specific tasks. Detailed instructions and knowledge come after the frontmatter. He could save his file as `agents/test-generator.md`, one of the skill's example names alongside `code-reviewer.md` and `refactorer.md`.